Onboarding notes for a marathon-training planner have one blank line left: how a new teammate gets into the web dashboard that shows Claude activity. The team lead drafted "go to platform.claude.com and log in," then wondered whether that step is right for a company that buys Claude through its AWS account.

The company uses Claude Platform on AWS, where Anthropic runs the models and AWS provides authentication, IAM-based access control and billing integration. The dashboard is the Claude Console, and a customer of this platform signs in to it through the AWS Console. The corrected note tells the teammate to start from the AWS Console and sign in to the Claude Console from there.

Once inside, the teammate can view usage, cost and workspaces for the planner. Subscription and billing matters are handled elsewhere, in AWS Marketplace.